Which fields arrive when Claude is about to use a tool? Hana, a data engineer customizing Claude Code for her own workflow, has been guessing at field names and rerunning her code until something works.

Her customization is a mod, a Claude Code plugin (v2.1.287 or later) made of hooks, which are functions that run on events. The answer sits in the mod's own folder. After Claude Code loads a mod from `--plugin-dir` in an interactive session, or loads one that Claude wrote, the `.claude-plugin/types/` directory holds declarations for the running version.

The file she needs there is `claude-code/index.d.ts`. It declares every event with its input and result, every namespace and method of the mods API (the `$` object that hooks receive), and the elements each surface can draw. To look up an event or method, she searches the file for its name, in this case `'tool.call'`.